**Why does adding a repository to PR Steward need write access?**

*I can view the repo on GitHub just fine, so I assumed I could add it. But the Claude Ship page says my GitHub account "cannot push to that repository". Isn't read access enough?*

No, being able to view it doesn't clear this message. During PR Steward setup, the **Claude Ship** page can say that your GitHub account "cannot push to that repository" or that adding it "needs write access", and both have the same two fixes. You can connect a GitHub account that is able to push to the repository. Otherwise, hand the step to an Owner or Claude Ship admin of your Claude organization, provided that person can push to it.